Call logs at a community theater's scheduling service show something odd: in a week of long runs, the agent has almost never touched the tool meant to show stage managers draft rehearsal calendars mid-task. The tool, `send_to_user`, takes a message and displays it verbatim without ending the turn, and its definition is correct.

This is expected on Claude Fable 5, which rarely calls such a tool when it is merely defined. The system prompt has to draw the behavior out with elicitation language, meaning text that says when to call it:

```text
Between tool calls, when you have content the user must read verbatim (a partial deliverable, a direct answer to their question), call the send_to_user tool with that content. Use send_to_user only for user-facing content, not for narration or reasoning.
```

The second sentence matters too, since over-calling the tool for narration defeats its purpose.